**Looking for a switch to allow outbound IPv6**

Someone who wants outbound IPv6 traffic for sandboxes installed with the Kubernetes recipe in anthropics/anthropic-cli will not find a Helm value that enables it. Whatever goes into the values file passed with `-f`, that traffic remains blocked. Closed IPv6 egress is a fixed property of the `cma-sandboxes` Helm chart, and none of its settings changes it.